Session length, cold-call prep timing, exam forecast cadence and the Leitner bucket schedule for flashcards are stored under study workflow in Anthropic's law-student plugin. A student's casebook paths, syllabi, papers, MBE sets, old exams, graded essays and prior outlines are stored under seed materials. The choice of UBE or state exam, the rotating subjects, flags for weak subjects and the cadence of MBE versus essay practice belong to bar prep. These groups are part of the profile that the claude-for-legal skill `/law-student:customize` edits.